The owner of a small translation bureau sets three rules for a glossary-updating agent: ordinary file work should mostly flow, any terminal command needs her sign-off, and the internet stays out of reach of the web tools. One Claude Managed Agents toolset entry expresses all three:

```json
{
  "type": "agent_toolset_20260401",
  "default_config": {
    "enabled": true,
    "permission_policy": { "type": "auto" }
  },
  "configs": [
    { "name": "bash", "permission_policy": { "type": "always_ask" } },
    { "name": "web_fetch", "enabled": false },
    { "name": "web_search", "enabled": false }
  ]
}
```

`default_config` puts the tools on `auto`, where the server evaluates each call and runs, denies or pauses it. The `bash` override switches shell commands to `always_ask`, so the session waits for a `user.tool_confirmation` event every time. The last two entries disable page fetching and web search. File tools can still pause occasionally under `auto`.